**My agent works with unreleased product names. I restricted `web_search` to a few trusted sites, so those names can't end up in a search, right?**

They still can. In Claude Managed Agents (beta), `allowed_domains` on `web_search` controls which sites the results are drawn from. It has no effect on what the query says, and the query still reaches the search provider. When the agent handles data you wouldn't want in a query, set the tool's permission policy to `always_ask`, so each search waits for approval. Without such data, `always_allow` is the recommendation. The other web tool has its own advice: give `web_fetch` the `auto` policy, under which the server evaluates each call, because a URL the agent fetches can carry data to the site it points to.